# Reply to a museum's technical lead about cataloguing photographs with Claude

Dear Marit,

You asked four things about using Claude's Messages API for the collection's photographs. Here are my answers in order.

**Will it read our files?** Claude takes images together with text in the same request. The supported media types are `image/jpeg`, `image/png`, `image/gif` and `image/webp`, so scans kept in any other format need converting to one of those first.

**How do the pictures reach Claude?** Each image names one of three source types. With `base64`, the encoded image data goes inside the request, which suits scans on your local drives. With `url`, you supply the picture's web address, which suits items already on the public site. With `file`, the request points to an image that you uploaded through the Files API.

**Can the results go straight into our database?** Your importer expects fixed fields, so use structured outputs. That feature guarantees JSON validated against a schema. If you also want Claude to look up an accession number in your collection system, give it a tool for that. Tool use is how Claude calls external services and APIs from within the Messages API.

**Does this tie us to one model?** It does not, as far as the interface goes: the Messages API is available on every Claude model. For your vendor record, it is also eligible for HIPAA readiness and for zero data retention, although restrictions on zero data retention apply to Covered Models.

With best wishes,
Jonas